**`APITimeoutError` and the retries before it (Anthropic Python SDK)**

`APITimeoutError`, a subclass of `APIConnectionError`, marks a Claude API request that timed out in the Anthropic Python SDK. Timeouts are among the failures that the SDK retries, twice by default. This matters most for non-streaming requests whose expected latency is longer than the configured timeout. In that case the client ends the connection and retries without having received a response. The default timeout for non-streaming requests is 10 minutes, and the `timeout` option changes it.